**What does the Analytics Agent plugin actually do? I saw the name in the Claude marketplace and couldn't tell.**

Analytics Agent is a plugin listed in the Claude marketplace for answering questions about your own data. You write the question in plain English, the way you would put it to a colleague, and the plugin answers with three things: the number itself, how that number is calculated, and what it is based on. If you asked how many orders came in last month, for example, the reply would carry the figure along with the calculation and its basis. The second and third parts mean that you see the method behind the result, and you are not left with a bare figure.